**How much reference text fits in one plugin**

Ingrid runs enablement for a sales team and has assembled a plugin with 2 MB of product notes. It uploads on her laptop but fails on a colleague's older install of Claude Desktop on third-party (3P).

With skill scanning on, Claude Desktop 20.10192.0 or later applies size limits to uploaded plugins. The total limit is 3.2 MB of text. Before 20.12914.0, it is only 1 MB, or 400 KB when the organization's model list has no model that allows larger skills (Claude Opus 5.5 is one such model). Her colleague's version falls under the lower total.

A per-file limit also applies. The app doesn't save a plugin with a text file of about 1 MB or more, or about 400 KB or more without such a model. Ingrid keeps each file below that mark, and her colleague updates the app.